Amara's trip-planning plugin for Claude Code is named `trips` and connects to a server called `weather`. During testing, Claude never fetches a forecast, and she spots this in the progress output:

```
plugin_trips_weather[not started: no mock]
```

The text belongs to the case's `mocked:` progress line in `claude plugin eval` (Claude Code v2.1.269 or later). By default Claude Code registers substitute MCP servers under the plugin's server names, and a substitute with no mock files is listed as `plugin_<plugin>_<server>[not started: no mock]`. Tools without a mock aren't available to Claude.

Amara can add one Markdown file per tool under `evals/mocks/weather/`, with the tool's answer as the body. Alternatively, `--allow-real-servers` starts the real process for unmocked servers; it runs as her, outside the run's sandbox, and its tools need an `--allow-tools` grant.